The owner of a small online tea shop has a product page and wants one advertisement made from it, but he does not know which styles he can pick from. The Smart Ad Creator in the QuickDesign CLI, the `ad-creator` command group, covers each step.

`concepts` lists the available concept slugs, the short names that identify each ad concept, and `--human` pretty-prints the list. `analyze` reads a product URL and extracts the product name, images, features and audience. `generate` then starts a single-concept job, which is asynchronous. It accepts an optional `--brand-kit`, and `--wait` with `-o` makes it poll until finished and save the result.

```bash
quickdesign ad-creator concepts --human
quickdesign ad-creator analyze <product-url>
quickdesign ad-creator generate --product-url <product-url> --concept <slug> --wait -o <path>
```